To keep token use down, a horoscope newsletter told Claude Opus 5 not to deliberate at all by sending `thinking={"type": "disabled"}`. After the model ID changes to `claude-opus-5-6`, the morning job stops with a 400 error:

```text
"thinking.type.disabled" is not supported for this model. Use "thinking.type.adaptive" and to minimize thinking, set "output_config.effort" to "low".
```

Claude Opus 5.6 can't have thinking turned off. Either change the type to `"adaptive"` or remove the `thinking` argument. Because the newsletter disabled it only to save tokens, a low effort level is the replacement; effort sets how much the model thinks. In Python:

```python
client.messages.create(
    model="claude-opus-5-6",
    max_tokens=16000,
    output_config={"effort": "low"},
    messages=[{"role": "user", "content": "Write today's entry for Libra."}],
)
```

Thinking stays on in this request, at the lowest effort level.